**Our teams are split across AWS, Google Cloud and Microsoft Foundry. Can all of them use Claude's browser use tool?**

Yes. The browser use tool (`browser_toolset_20260801`) has stable status on each of these platforms:

- Claude API
- Amazon Bedrock
- Amazon Bedrock (bedrock-runtime)
- Claude Platform on AWS
- Claude Models on Google Cloud (Anthropic managed)
- Claude Models on Google Cloud (Google managed)
- Microsoft Foundry

It is a client toolset, so your application runs the browser and executes Claude's calls. Keep two limits in mind. The tool is not currently available in Claude Managed Agents, and the browser toolset class in the Python and TypeScript SDKs is in beta even though the tool itself is stable.